# Waiver compared: attorney-client privilege and work product

Waiver is the loss of a privilege's protection. The privilege-log-review skill, part of the litigation-legal plugin in Anthropic's claude-for-legal repository, instructs Claude that waiver doctrine differs by the type of privilege claimed.

| | Attorney-client privilege | Work product |
|---|---|---|
| Breadth of waiver | Often broad | Narrower |
| Key doctrine | Subject-matter waiver can sweep in related communications on the same topic | Courts typically separate opinion work product from fact work product |
| Consequence | Related communications may be drawn in | Waiving fact work product does not automatically waive opinion work product |

Within work product, the skill describes opinion work product as the more strongly protected of the two kinds.

These are general descriptions, and the skill does not let them settle a particular call. Before Claude recommends producing anything, it is to confirm the forum's waiver doctrine separately for each privilege claimed. An `[UNCERTAIN]` flag stays on every waiver call until counsel confirms it.

Related caution shapes how the skill handles doubtful privilege designations. It compares the two possible mistakes to doors. Under-marking a document waives privilege, which is a one-way door. Over-marking is a two-way door, since the attorney corrects it in review. The instruction that follows is "Prefer the recoverable error," so a designation in doubt is kept rather than dropped.